**A direct path to the mail host in self-hosted Managed Agents**

Correct values alone aren't enough for mail on a self-hosted Claude Managed Agents server: the server must also be able to reach the host and port directly. So a connection problem calls for reviewing `mail.host` and `mail.port`, and for testing that path from the server itself, with a restart after the fix. The messages that call for these checks contain `connection refused`, `i/o timeout`, or `lookup`.